**Q: Can an agent break its own sandbox in the claude-quickstarts OpenShell demo? And do old sandboxes clean themselves up?**

An agent can break it. It runs as the same user as the process that holds the NVIDIA OpenShell sandbox open, and killing that process puts the sandbox in `Error`. The host script `on-work.sh` then deletes the sandbox, `/workspace` included.

Stopped sandboxes, on the other hand, are never removed automatically. To clear them, select by the demo's app label:

```sh
openshell sandbox delete $(openshell sandbox list --selector app=shs-openshell --names)
```

Be aware that this command deletes all of the demo's sandboxes, running ones included, along with their logs.